Speed, effort level and inference geo can be set next to the model ID when you define an agent in the Claude Managed Agents beta. They travel together in one object, as this Python call shows:

```python
agent = client.beta.agents.create(
    name="Coding Assistant",
    model={
        "id": "claude-opus-5-6",
        "speed": "standard",
        "effort": "high",
        "inference_geo": "global",
    },
)
```

If you have nothing to specify beyond the ID, the bare string `"claude-opus-5-6"` works too. Both forms are valid values of the agent's `model` field.